### Two models, two defaults, one request builder?

*Our router sends Messages API calls to several Claude models. Some reason on their own, and others answer flat unless told otherwise. I was about to write an if/else for each model.*

Skip the branching. Set the `thinking` field to `{"type": "adaptive"}` and send it to all of them. That value turns on adaptive thinking, in which Claude determines for each request whether to think and for how long. The setting serves models that think by default and models that think only when asked, so your builder can produce an identical request for both groups. In the Python SDK, it is one keyword argument to `client.messages.create`:

```python
thinking={"type": "adaptive"}
```

It applies to models that support adaptive thinking, such as `claude-opus-5-6` and `claude-sonnet-4-6`.